**I pulled a session transcript expecting to see Claude's reasoning and the screenshot the user shared. Am I missing a step?**

You aren't missing anything; that material is outside what transcripts carry. Session transcripts from Anthropic's Compliance API contain three kinds of content only: user prompts, assistant responses, and tool activity. Thinking blocks are omitted, and so are images and any other binary content.

For local sessions, meaning those that run on a user's machine, the transcript marks the gap. Where binary content such as your screenshot was left out, a placeholder `text` block appears in its position. Write your parser with that in mind, since a `text` block in a local transcript may be this placeholder and not something that the user or the assistant wrote.